# Troubleshooting: an MCP client shows empty fields despite elicitation defaults

**Symptom.** A Model Context Protocol (MCP) server sends an elicitation, which is a request for information from the user described by a schema. One property sets a default, as in this TypeScript fragment, but in one client the field appears blank.

```typescript
cc: {
  type: "string",
  title: "CC",
  default: "john@company.com"
}
```

**Likely cause.** The client may not support defaults. Under SEP-1034 (created 2025-07-22, status Final), the proposal that added defaults to string, number and enum schemas, clients that support defaults SHOULD pre-populate form fields, while clients without support MAY ignore the field entirely. A client that doesn't understand `default` skips it, which lets each client adopt the feature at its own pace.

**Is the request broken?** An ignored default is permitted behavior. SEP-1034 described the change as fully backward compatible, with no breaking changes, and elicitation requests written earlier continue to work unchanged.

**Could the protocol have made defaults mandatory?** That option was considered. SEP-1034 rejected required defaults because they would break existing implementations, so `default` stayed optional.

**What to check on the server.** Confirm that the default matches the schema type and, for an `EnumSchema`, that it is one of the valid enum values. Then have the server read what the client actually returns. Supplying a default does not determine the reply, because the client retains full control over what data is sent to the server.

SEP-1034 records the design as accepted and omits later protocol changes, so confirm these rules against the current MCP specification and its changelog.